**Finding, editing and removing content through the Confluence Cloud API**

An existing Confluence page typically passes through four API operations: it is found, read, updated and eventually deleted. The confluence-api skill in Anthropic's claude-tag-plugins repository documents a rule for each stage.

Finding content relies on CQL, Confluence's search syntax, with queries such as `type = page AND space = ENG AND label = "howto"`. CQL belongs to v1, because v2 offers no search at all. Since both versions return the same numeric IDs, an ID from `GET /rest/api/content/search` can be passed directly to `GET /api/v2/pages/{id}`.

Reading needs care when the body is requested in the `atlas_doc_format` representation. The `value` field then holds JSON encoded as a string inside the response, so it must be parsed a second time. Before writing, the edited document (`$adf`) is turned back into a string.

```
# read
jq '.body.atlas_doc_format.value | fromjson'
# write
jq -n '{representation:"atlas_doc_format", value: ($adf | tojson)}'
```

Updating depends on the version that was read. A PUT to a page has to send `version.number` set to that version plus one, and the same holds for blog posts, comments and properties. The skill's reference calls forgetting this the #1 source of `409 Conflict`.

Deletion is soft by default: a DELETE request moves the content to the trash. Permanent removal uses `?purge=true`, which is restricted to admins and works only on content that has already been trashed.